A risk officer at a credit union has a long list of actions that a planned AI system could take by itself. He is unsure which ones a person should sign off on, and what ought to happen when something breaks halfway through.

Both questions are addressed in Anthropic's October 30, 2025 article "Building AI agents for financial services." It advises teams to identify which actions will require human-in-the-loop authorization, meaning that a person approves the action. The need may come from a risk perspective or from a regulatory one, so he can test each item against both. For high-risk actions, the article adds a second step, which is to consider how the system, agentic or otherwise, can fail in a known safe state. This matters because, as the article notes, financial agents' choices often affect customer accounts, market positions or regulatory standing immediately.